`retro-analyst` is the reliability pattern analyst in the Rootly plugin for Claude. According to the plugin's marketplace listing, it is for retrospectives, recurring-incident clustering and systemic improvement recommendations. Retrospectives are one of the four areas of incident management that the Rootly plugin covers, the others being deploy safety, incident response and on-call management.